Suppose an organization's Claude Cowork rollout shows few named wins per cohort and a poor cost-to-value comparison. The cause is almost always earlier in the chain: people aren't using Claude Cowork, or they aren't using it deeply. An administrator should therefore examine adoption measures such as activation rate and week-2 retention, and depth measures such as sessions per active user. Because the metrics table runs from adoption to depth to value, checking upstream is called looking left first.